**Q: I've always made slash commands by dropping a Markdown file in `.claude/commands/`. Still the way to go in Claude Code?**

That directory still works, but use a skill for anything new. `.claude/commands/` holds single-file commands: a prompt saved as `.claude/commands/deploy.md` runs as `/deploy`. A command is invoked with `/command-name` or when Claude matches the task to it. A skill is a folder in `.claude/skills/` with a `SKILL.md` file, and it can bundle reference docs, templates or scripts alongside the prompt, where a command is a single file. Skills are invoked the same two ways, with `/skill-name` or when Claude matches the task.